Tomasz is writing a script that loads his company's Claude Enterprise audit log export into an internal dashboard. His code groups rows by the type of thing affected, and he is unsure where rows about Microsoft Entra tenant connections belong.

Two events cover those connections: `org_entra_tenant_linked`, for a tenant connected to the organization, and `org_entra_tenant_unlinked`, for a tenant disconnected from it. Neither has an entity type; both are marked n/a. An entity is the object an event affects, described in the `entity_info` column, so Tomasz should not group these two events by entity. The tenant is identified instead by `entra_tenant_id` in `event_info`.

Both events are listed with a date added of 2026-11-23. Audit logs are an Enterprise-only feature, exported by Owners and Primary Owners.